**We authenticate Claude Code with workload identity federation, and our federation rule spans several workspaces. How do we pick which one the token is for?**

Set `ANTHROPIC_WORKSPACE_ID`. This environment variable was added in Claude Code 2.1.141, released May 13, 2026, for workload identity federation. It scopes the minted token, meaning the token issued through federation, to one specific workspace. The variable was introduced for the case you describe, where the federation rule covers more than one workspace. Put it in the environment where Claude Code runs, naming the workspace you want, and make sure that installation is on 2.1.141 or later.